**Q: We run Claude Desktop on 3P against Amazon Bedrock. Can SSH remote sessions use our named AWS profile, and can someone pick up an earlier session again?**

Yes to both. On Amazon Bedrock, an SSH remote session in Claude Desktop on third-party (3P), where the Claude Code engine runs on a remote host, can use a named profile and can resume a session that is saved on the host. When your configured credential kind is an AWS profile, the host needs a profile of the same name, because Claude Desktop copies no AWS credential files there. Commands that Claude runs on the host can use the same credentials. SSH remote sessions on 3P require Claude Desktop 1.40609.0 or later.